Can a developer catch a declined Claude API request and reroute it without handing the job to server-side fallback or an SDK middleware? Yes. Claude Platform allows the application itself to recognize the refusal and then submit the refused request to another model from the same code. Anthropic calls this approach "your own retry," and it demonstrates the approach in the example "Retrying a refused request on another model."